A lead programmer reviewing an Unreal app with Zoom meetings notices that several Blueprint nodes have drifted apart, and each graph now checks its inputs in its own way. She wants one place for those checks without rewriting the whole feature in C++. The Blueprint/C++ guardrails in the Unreal Meeting SDK join/start pattern of the Zoom plugin for Claude, a partner-built plugin in anthropics/knowledge-work-plugins, recommend: "Keep a thin C++ adapter for shared validation logic when Blueprint nodes diverge."

The recommendation has three parts. It applies when Blueprint nodes diverge, the adapter is written in C++, and it stays thin, holding the validation logic that is shared. Following it, the lead moves the common checks out of the separate graphs and into a small C++ layer that they share.